**`YUVRawDataI420`**

`YUVRawDataI420` is the object that carries a raw video frame in the Zoom Meeting SDK for Windows. Its data is in YUV420 (I420) format, made of a Y plane, a U plane and a V plane. As the Zoom plugin's zoom-meeting-sdk-windows skill shows, `GetStreamWidth()` and `GetStreamHeight()` return the frame's dimensions. `GetYBuffer()` returns the brightness plane, `GetUBuffer()` the blue-difference plane and `GetVBuffer()` the red-difference plane.

```cpp
int width = data->GetStreamWidth();
int height = data->GetStreamHeight();
data->GetYBuffer();   // Brightness
data->GetUBuffer();   // Blue-difference
data->GetVBuffer();   // Red-difference
```